Two of the common errors in the `journal-entry-prep` skill of Anthropic's Finance & Accounting plugin concern accruals. The skill describes a missing reversal as an accrual entry that was not set to auto-reverse, which causes double-counting. It describes stale accruals as recurring accruals that have not been updated for changed circumstances. Both appear in its list of 12 errors to check for in journal entries.